**Operator runbook: working the approval queue for a Managed Agents agent**

This runbook covers an agent in Claude Managed Agents whose built-in tools (`agent_toolset_20260401`) use the `auto` permission policy and whose `mcp_toolset` remains on `always_ask`.

**What reaches the queue.** Every MCP call arrives, because `always_ask` pauses for approval each time. Built-in tool calls arrive only sometimes. Under `auto` the server looks at each call separately, using the tool, its input and the session content up to that moment, and chooses among running it, denying it and pausing for approval. Only paused calls need a decision from you, and a denial by the server cannot be overridden from the client. Two calls to the same tool may be handled differently.

**How to clear items.** Answer with `user.tool_confirmation` events. A confirmation may point at an `agent.tool_use`, `agent.mcp_tool_use` or `agent.custom_tool_use` event, and its `tool_use_id` is that event's `sevt_` ID. When several items are pending, place all the confirmations in one `events` request:

```json
{ "type": "user.tool_confirmation", "tool_use_id": "sevt_abc123", "result": "allow" }
{ "type": "user.tool_confirmation", "tool_use_id": "sevt_def456", "result": "deny" }
```

**When the queue feels long.** Do not move the MCP toolset to `auto` merely to match the built-in tools. `auto` is the recommended policy for the agent toolset, but on an `mcp_toolset` it lets calls go out to a third-party service without a reviewer. Make that change only when the user has asked for fewer approvals.